**Q: I like to know what a script does before I run it. What does the bootstrap script in the "Agents that remember" workshop download and create?**

In the Code with Claude 2026 workshop "Agents that remember," `scripts/bootstrap.sh` first downloads the preview `ant` CLI, the command-line tool used in the exercises, to `./ant`. It then creates or reuses an agent and an environment in your workspace and seeds three historical sessions there. The resulting IDs are written to a file called `.bootstrap-vars`, which you load into your shell:

```bash
./scripts/bootstrap.sh
source .bootstrap-vars        # sets PATH, AGENT, ENV, HIST1/2/3
```

After sourcing, the workshop's commands refer to the agent as `$AGENT` and the environment as `$ENV`. Your organization must be opted into the research preview before you run the script.